**Intercepting events and watching hook activity in the Python Agent SDK**

To intercept events during an agent session, a Python Agent SDK app builds a dictionary from `HookEvent` keys to lists of `HookMatcher` values and passes it as the `hooks` option of `ClaudeAgentOptions`, which is `None` when left unset. Seeing the hooks' lifecycle in the stream of messages is a separate choice. Those events, delivered as `HookEventMessage` objects, are left out by default and are included once `include_hook_events` is switched from `False` to `True`.

```python
async for message in query(
    prompt="Run the tests",
    options=ClaudeAgentOptions(hooks=hook_config, include_hook_events=True),
):
    print(message)  # HookEventMessage objects are among these
```